**Showing users how to get the most from an MCP server**

The author of a travel server may want to ship a ready-made vacation planning template that accepts an origin, a destination and dates, or simply to demonstrate the best way to work with the server. The Model Context Protocol (MCP) has a server feature for both goals. It packages expected inputs and interaction patterns into a structured template that can be parameterized for a domain and used again and again. MCP calls these templates prompts.